`rerank_results`, the Python re-ranking function in the Claude Cookbook's retrieval augmented generation (RAG) guide (July 2024), does not remove repeated indices from Claude's reply. The recorded Level 3 run (Claude 3 Haiku generating, Claude 3.5 Sonnet judging) showed the effect. For one question only 2 candidates were available while 3 were requested, the reply was "1, 0, 0", and the code parsed it as `[1, 0, 0]`. The filter applied afterward checks only the range:

```python
relevant_indices = [idx for idx in relevant_indices if idx < len(results)]
reranked_results = [results[idx] for idx in relevant_indices[:k]]
```